Who is currently a member of a given organization? The Claude Compliance API answers that question with a GET request that names the organization in the path and ends in `/users`. What it lists is the organization's current user members. With `{org_uuid}` standing for the organization, the call, named "List organization users", is:

```
GET /v1/compliance/organizations/{org_uuid}/users
```